# Code review: three broken `--json-schema` calls to Claude Code

A teammate's script runs Claude Code in non-interactive mode (`claude -p`) and passes a JSON Schema through the `--json-schema` flag. Three drafts of the call failed, each at a different stage.

```bash
# Draft 1
claude -p "List the authors" --json-schema '{type: object}'
# Draft 2
claude -p "List the authors" --json-schema '["object"]'
# Draft 3
claude -p "List the authors" --json-schema '{"type": "record"}'
```

**Draft 1.** The unquoted key makes the value unparseable as JSON. Claude Code catches this before compiling anything and reports `Error: --json-schema is not valid JSON`.

**Draft 2.** An array parses as JSON but isn't an object, so the second pre-compilation check answers `Error: --json-schema must be a JSON object`.

**Draft 3.** This value passes both early checks and reaches JSON Schema compilation. A schema that fails there makes `claude` exit with code 1 without running the prompt, and the message has this shape:

```text
Error: --json-schema is not a valid JSON Schema: data/type must be equal to one of the allowed values
```

Read what follows the second colon. It is the validator's diagnostic, and it names the failing keyword or location. Correct that part and rerun.

**A line to keep, with a caveat.** The final schema marks a field with `"format": "email"`. That is valid, but Claude Code takes `format` as an annotation only and doesn't enforce it, so the script shouldn't assume the value was checked.

**Version note.** The author remembered different behavior, which matches releases before v2.1.205. On those versions an invalid schema raised no error and yielded unstructured output, and any schema containing `format` counted as invalid.